Not every decision in a Claude Code workflow can be written as a fixed rule. When a condition calls for judgment, a Claude model can evaluate it, and Claude Code has two hook types that work this way: prompt-based hooks and agent-based hooks. They complement the user-defined shell command hooks that handle deterministic rules at set points in Claude Code's lifecycle.